`src/main.ts`, `src/slack-events.ts` and `src/agent.ts` are three files in the Slack × Claude Managed Agents quickstart (anthropics/claude-quickstarts). The first holds the Bun server and its routes. The second verifies the Slack signature, handles `url_verification` and performs a fire-and-forget kickoff. The third calls `sessions.create` to open a Managed Agents session and sends a `user.message`, with the routing metadata that directs the reply back to Slack.